**Estimating context growth for a 40-step desktop automation with Claude**

*Planning a job where Claude's computer use tool fills in a legacy desktop app, with about 40 screenshots per run. What number should I plug into my spreadsheet?*

Count roughly 1,000–1,800 input tokens for every screenshot your application returns. Forty of them put about 40,000–72,000 input tokens into the conversation history, before any text.

Tokens aren't the only thing that accumulates. The Claude API also limits how many images a request can hold and how large the request can be, and a long agent loop moves toward both limits as screenshots pile up. Plan to shorten the history before it reaches them. On models with preserved thinking, use on-demand compaction (in beta). On other models, prune, meaning remove older screenshots.